# One Update Deployment endpoint, three places to call it

In Claude Managed Agents, a deployment is a configured instance of an agent. It binds the agent to an environment, credentials, initial events and an optional schedule so that it can run autonomously. An existing deployment is changed with the beta Update Deployment endpoint, `POST /v1/deployments/{deployment_id}`. That endpoint can be reached on the direct Claude API at `api.anthropic.com`, on Claude Platform on AWS, and on Google Cloud (Anthropic managed).

Much of the request stays fixed from one platform to the next. The JSON body for a given change is identical, and so are three headers:

```
Content-Type: application/json
anthropic-version: 2026-10-21
anthropic-beta: managed-agents-2026-04-01
```

The address and the authentication are the parts that vary. Claude Platform on AWS builds the AWS region into the hostname and puts the API path directly after it:

```
https://aws-external-anthropic.$AWS_REGION.api.aws/v1/deployments/$DEPLOYMENT_ID
```

Google Cloud (Anthropic managed) uses the host `claude.googleapis.com` and a longer path. The project comes first, then the `global` location, then the workspace, then `/invoke`, and only after that the API path `/v1/deployments/{deployment_id}`:

```
https://claude.googleapis.com/v1/projects/$ANTHROPIC_GOOGLE_CLOUD_PROJECT/locations/global/workspaces/$ANTHROPIC_GOOGLE_CLOUD_WORKSPACE_ID/invoke/v1/deployments/$DEPLOYMENT_ID
```

Comparing the two addresses shows where each platform carries the workspace ID. The Google Cloud URL contains it as the segment `workspaces/$ANTHROPIC_GOOGLE_CLOUD_WORKSPACE_ID`. The AWS URL has no workspace segment, and Anthropic's example request for Claude Platform on AWS names the workspace in an `anthropic-workspace-id` header instead.